**Q: I came across something called Loops in the Claude marketplace. What is it supposed to let me do?**

Loops is a plugin listed in the Claude marketplace at claude.com/marketplace/plugins/loops, where its tagline reads "Run Loops with Claude." The listing describes it as a way to work with Loops without leaving Claude. The intended way to use it is conversational: in the listing's words, "Just tell Claude what you want to do." The listing page also has an "Add to Claude" link, which opens in a new tab.